**Q: A colleague told me Managed Agents sessions are throwaway, so nothing sticks around and they count as zero data retention. Is that right?**

That is mistaken on both points. In Claude Managed Agents (beta, header `managed-agents-2026-04-01`), a session is a stateful resource. Its transcript persists until you delete it, so removal is a step that you take yourself.

As for zero data retention (ZDR), Managed Agents is not eligible. There is a single exception: self-hosted Managed Agents, where your own workers serve a `self_hosted` environment, under Legacy ZDR. Both parts of that condition matter. Running self-hosted workers is not enough to fall under the exception, which applies only under Legacy ZDR.